A short @-mention on an Asana task was how an AI agent was asked to factor an earlier talk track into a briefing document for a speaking engagement. Brevity was possible because the requester had used the agent many times and the referenced material already sat in Asana's Work Graph, its map of tasks, projects, goals, and conversations. Both request and response were visible to a colleague on Asana's communications team, who could work with the agent simultaneously. The requester was Chief Product Officer Arnab Bose, whom that team had asked to review the document.